Claude Code loads `AGENTS.md` as project instructions through one of its built-in mods, which are plugins whose event handlers run inside Claude Code. The mod is on in every session apart from the ones that can't read `AGENTS.md`, and `/plugin` lists it as `cc-plugin-agents-md`. Its code is public and also shows a plugin with a `userConfig` option. To read it, open `agents-md` in the `mods` directory of the anthropics/claude-code repository, at https://github.com/anthropics/claude-code/tree/main/mods/agents-md.